**Q: Plan: standardize on the OpenAI SDK for all our Claude calls, including request logging and our Apple app. Sound reasonable?**

I'd reconsider. The OpenAI SDK compatibility layer does let you call the Claude API with the OpenAI SDK, but it is meant for testing and comparing models.

Your two needs have their own features. For logging, SDK middleware is a hook in the Anthropic SDKs that runs your code before each request is sent and again after its response is received. For the Apple app, the Apple Foundation Models Swift package makes Claude available as a language model in Apple's Foundation Models framework.

Keep the compatibility layer for the times you want to try Claude against other models.